# Glossary: terms that appear when a thinking-off request is refused

These entries cover Claude's Messages API (`/v1/messages` with `thinking`).

**Thinking off.** A request whose `thinking.type` is `"disabled"` or `"between_tools"`, so that Claude starts its answer or first tool call with no reasoning beforehand. With either value, `thinking` takes no other field.

**`capabilities.thinking.types`.** The part of a Models API response that describes which `thinking.type` values a model accepts. Read it before sending a request.

**`supported`.** The flag on each value in `capabilities.thinking.types`. When it is `false` for the value that a request sends, the Messages API answers with a 400 error.

**Thinking block clearing.** A feature that conflicts with thinking off. A request that uses both is refused with a 400 error, so drop it from requests that turn thinking off.

**`block_binding`.** A field of preserved thinking. It is the second conflict: sent together with thinking off, it produces a 400 error.

**Zero data retention.** A data handling arrangement for which turning off thinking is eligible. Restrictions apply to Covered Models.

**HIPAA eligibility.** Turning off thinking is HIPAA eligible. Thinking titles, a beta feature, are the exception.

**`thinking-display-titles-2026-12-01`.** The beta header for thinking titles. Because thinking titles aren't HIPAA eligible, a request from a HIPAA-enabled organization that carries this header returns a 400 error.

Since all of these refusals share the 400 status code, the status alone doesn't identify the cause. Compare the request with each entry: the model's `supported` flags, the two conflicting features and the beta header.